**How `search_result_index` is numbered**

`search_result_index` counts from 0 over every `search_result` block in a Claude Messages API request, in order of appearance. It is an integer field of a `search_result_location` citation and identifies the result being cited. The count runs across all messages and tool results and doesn't restart in each one. If the first user message holds three search results and a later tool result holds two more, the three have indexes 0, 1 and 2, and the tool's results have indexes 3 and 4.